**A plugin we install already provides its own MCP server. Can I set tool permissions for it in Claude Desktop's `managedMcpServers` without the app launching anything?**

Yes. Claude Desktop v2.110.0 (2026-09-15) added the `transport` value `policy-only` for `managedMcpServers` entries. Such an entry sets `toolPolicy` for an MCP server that an installed plugin provides, matched by `name`, and the app doesn't connect to or launch anything for it. It takes precedence over `orgPluginSettings` for that server in Chat, Cowork and Code.

Earlier releases drop the entry, list it under Configuration parse errors in the diagnostic report, and apply `orgPluginSettings` instead. Keep the same permissions in `orgPluginSettings` while those releases are in use, and don't deploy a list made only of `policy-only` entries until every device has updated.